**`code_execution_requests` and where it sits**

`code_execution_requests` is the field through which a Claude API response reports use of the code execution tool, the sandbox in which Claude runs Bash commands and works with files. It is nested one level down, inside `server_tool_use`, which in turn sits in `usage` next to the token counts. Execution time for this tool is tracked separately from token usage.

```json
{
  "usage": {
    "input_tokens": 105,
    "output_tokens": 239,
    "server_tool_use": {
      "code_execution_requests": 1
    }
  }
}
```